**Q: New to scRNA-seq here. I've been assuming mitochondrial genes have the same name prefix in mouse and human data. Can I run QC on both without checking?**

No, the prefixes differ by species. Mouse mitochondrial genes start with `mt-`, while human ones start with `MT-`. For this reason the single-cell-rna-qc skill, which belongs to the bio-research plugin in Anthropic's knowledge-work-plugins repository, lists checking gene annotations among its best practices for single-cell RNA-seq quality control. The skill's `scripts/qc_analysis.py` script accepts `--mt-pattern`, `--ribo-pattern` and `--hb-pattern` to set gene name patterns for different species, and the `calculate_qc_metrics` function in `scripts/qc_core.py` takes matching `mt_pattern`, `ribo_pattern` and `hb_pattern` arguments.